Two minutes after asking `@Claude` in Slack to clean up the test suite, a QA lead named Hana realizes that she forgot something: the payment tests must stay untouched. In Claude Code she would interrupt and reprompt, or edit a file herself. In Slack she isn't sure how to stop and redirect the work.

In Claude Tag, Anthropic's hosted Slack app, steering happens by replying in the thread. A reply takes the place of interrupting Claude Code to edit a file or reprompt. Hana writes in the same thread, "Leave the payment tests as they are." Corrections and added constraints land as messages, and Claude folds them into the running task. The reply has to go in the original thread, because each thread is its own session with its own sandbox.